`chat_cowork_unified_metrics.chat.distinct_projects_created_count` and `chat_cowork_unified_metrics.sessions.artifacts_created_count` are exact in date-range mode of List User Activity (`GET /v1/organizations/analytics/users`; Claude Enterprise; `read:analytics` scope). Date-range mode covers a window set with `starting_date` and `ending_date`. A creation belongs to exactly one day, so per-day counts never overlap, and their sum over the window is the exact count of distinct creations. Both fields cover activity while Chat and Cowork unified (Cowork's features inside claude.ai chat) was on.